On her first morning, a new mobile developer finds that Claude Code is still signed in to her personal account. The person beside her can't find the company sign-in choice at all.

These are typical Claude Code login issues, and three common fixes cover most of them. To switch accounts, she signs out and back in from inside Claude Code, running one command after the other:

```
/logout
/login
```

Her neighbor, whose enterprise auth option is missing, should update Claude Code:

```
claude update
```

Once the update finishes, he should restart the terminal, which is the third fix. An administrator handling onboarding can pass these along as first steps: `/logout` then `/login` for the wrong account, `claude update` for an absent enterprise option, and a terminal restart after updating.